A Claude user who wants to look up meeting notes, transcripts, calendar events or emails held in Circleback can do so through a connector in the Claude marketplace. The same connector covers people and companies, and its listing ends the enumeration with "and more." This marketplace entry is named Circleback, and its stated purpose is to bring context from Circleback into Claude for searching and access.